**Copyright mode: ownership check and output**

Copyright mode in the infringement-triage skill of the ip-legal plugin (anthropics/claude-for-legal) tells Claude to ask whether the claimant is the owner of the work or an exclusive licensee with standing. Work-for-hire issues, joint authorship, assignments and termination rights are all flagged. The mode's output flags the factors, presents the fair-use balance with the words "the triage does not conclude", and adds threshold notes on ownership, registration and safe harbor. It finishes by routing the matter according to the enforcement posture set in the practice profile.